A dozen parallel workers at an e-commerce analytics company each fetch the same CSV from Anthropic at startup, and some of them fail with assorted errors.

They are downloading the zero data retention (ZDR) eligibility list on the Claude API with the Python SDK's `client.beta.user_profiles.eligibility_lists.download` (beta `platform-efs-attestation-2026-11-05`). An organization can download up to five times a minute, so one download per list version is the right design. The errors mean the following:

| Status | Request | Meaning or action |
| --- | --- | --- |
| 429 | Download | The limit was exceeded, so wait 60 seconds. |
| 404 | Download | Find the newest version again and use its ID. |
| 403 | Either | The credential lacks the required role, which is developer or higher. |
| 503 | Either | Try again. |

"Either" covers both the download and the `eligibility_lists.list` request that finds the newest version.